**Q: `cost_type` is null on every row of my Claude Enterprise cost report. How do I see web search spend separately?**

Group by it. When `GET /v1/organizations/analytics/cost_report` is called without `group_by[]=cost_type`, the field is null and `amount` is the combined total of all components. With that grouping, `cost_type` names the cost component: `code_execution`, `tokens` or `web_search`.

```bash
curl -G https://api.anthropic.com/v1/organizations/analytics/cost_report \
    -H 'anthropic-version: 2026-10-21' \
    -H "Authorization: Bearer $ANTHROPIC_API_KEY" \
    -d 'starting_at=2026-09-01T00:00:00Z' \
    -d 'group_by[]=cost_type'
```

The endpoint is a legacy report, available to organizations on a Claude Enterprise plan with an API key that has the `read:analytics` scope. If you are starting a new integration, use `GET /v1/organizations/analytics/cost` instead.